Shadow IT has traditionally plagued security teams, and Anthropic works to avoid it among its internal teams that are not technical. Jason Clinton, Anthropic's Deputy CISO, wrote on July 21, 2026 that nudges appear when a pull request (PR) is being made, and they push these teams toward putting their app on Anthropic's low-code app-hosting platform.